Each agent can get a signed token on a self-hosted Claude Managed Agents server, but the signature comes from your server and not from Anthropic. Your server is the issuer, and you have it sign one token per agent. This arrangement stands in for the hosted service's Anthropic-signed workload authorization grants, which a self-hosted deployment doesn't offer.